**Getting Claude Code installed on a Linux machine that is short of RAM**

At least 4 GB of RAM is required for Claude Code, so switching to a larger instance is one way out when a small Linux server can't finish the install. Two other options work on the existing machine: stopping other processes to free memory, and adding swap space so that disk serves as overflow memory. Whichever you choose, rerun the installer afterwards. The failure these steps address is an install that is killed on a low-memory Linux host and ends with exit code 137.